A medical writer has just finished a trial forecast and wants to know what form the results take on disk. She wonders whether they are locked in some protected store or sitting there as ordinary files.

They are ordinary files. The clinical-trial-forecast skill, which runs in Claude Science and comes from Anthropic's anthropics/life-sciences repository, has scripts that write plain, unencrypted files to the user's run folder. The run folder is the directory she made for this trial, for example `~/trial-forecast`. Its `outputs/deliverables/` directory holds `forecast_summary.json` with the probability of success, the report as `forecast_report.md` and `.html`, `forecast_claim_ledger.md` with each headline claim and its checker's verdict, and the `model/` directory. The skill's scripts do not encrypt what they write there, a point the README lists under the label "Where your data goes."